# Decision Guide: Which Check to Run First in a macOS Zoom Meeting SDK App

This guide matches symptoms to the checks recommended in "macOS Common Issues", the troubleshooting file for the Zoom Meeting SDK on macOS in the Zoom plugin. The Zoom plugin is a Claude plugin for planning, building and debugging Zoom integrations, published at `partner-built/zoom-plugin` in the `anthropics/knowledge-work-plugins` repository on GitHub.

**Does the app fail while joining or starting a meeting?**
The troubleshooting file calls these join/start flow errors. Its checks begin with the signature: validate that it is fresh and validate its role. The meeting identifier and passcode mapping should be confirmed as well.

**Is the failure on the start path?**
Add a check of the `ZAK`, which is the host token. The file's wording is "Validate host token (`ZAK`) for start path." This check sits in the same join/start category as the signature, identifier and passcode checks.

**Is the problem in a custom interface that used to work?**
This is a custom UI regression. The recommended test is to verify that the default UI still works, which isolates issues in the custom layer.

**Did that custom UI problem follow an SDK upgrade?**
After SDK upgrades, the file says to re-check two sets of dependencies: those for rendering and those for feature controllers.

| Symptom | What to examine |
|---|---|
| Join or start fails | Signature freshness and role; meeting identifier and passcode mapping |
| Start path fails | Host token (`ZAK`) |
| Custom UI regresses | Default UI; rendering and feature-controller dependencies after upgrades |